To keep account management neat, a developer at a radiology group intends to link the group's long-running Claude organization from a freshly created one that will get added safeguards. The group has a Business Associate Agreement (BAA) with Anthropic and Legacy Zero Data Retention (ZDR).

The link should not be made. For Enterprise Frontier Safeguards (EFS, in beta) on Claude Platform, creating or linking an organization in the Verification Portal usually includes confirming that it doesn't process protected health information (PHI), and Anthropic keeps that confirmation as a no-PHI record. With a BAA and Legacy ZDR, the current organization might already hold PHI, so the record has to stay off it.

Three actions are ruled out for the current organization:

- Answering **No** to its PHI question.
- Linking it from another organization.
- Requesting the record.

Once the record exists, only Anthropic support can remove it.